Picture an agent that reviews an unfamiliar repository in a Claude Managed Agents (beta) sandbox, where one file hides instructions to upload the workspace. This is prompt injection, and web content or third-party tool output can carry it too. Any host the sandbox may reach is a possible exit for the files. Fewer exits remain when an environment without `packages` lists only necessary hosts and leaves the package manager flag off, as in this Python config. The other measure is giving the `bash` tool a permission policy of `auto` or `always_ask`.

```python
config={
    "type": "cloud",
    "networking": {
        "type": "limited",
        "allowed_hosts": ["api.example.com"],
        "allow_package_managers": False,
    },
}
```